Four raw search results (a chat message, an email, a design document and a completed task) can become one paragraph explaining that a team picked REST over GraphQL, followed by source entries such as `~~chat: #engineering thread (Jan 14)`. Names like ~~chat, ~~email, ~~cloud storage and ~~project tracker stand in for whichever tools are connected. Producing that trustworthy narrative and its dated source list is the job of the knowledge-synthesis skill in Anthropic's enterprise-search plugin, which describes its role as "the last mile of enterprise search."